**Top level of the `create_calendar_event` `input_schema`**

The `input_schema` of `create_calendar_event`, the example tool in Anthropic's Claude API tutorial "Build a tool-using agent", is a JSON Schema describing the arguments Claude should pass. Its outermost layer declares `"type": "object"` and defines five `properties`: `title`, `start`, `end`, `attendees` and `recurrence`. A sibling key names the mandatory ones:

```python
"required": ["title", "start", "end"],
```

`attendees` and `recurrence` are defined as properties but absent from that list, which makes them optional fields of the tool call.